**`metadata` links a session to its inputs**

`metadata` (spelled `Metadata` in C# and Go) is the session field that carries file references to self-hosted infrastructure in Claude Managed Agents (beta). The developer fills it with pointers, for example an S3 path or a commit SHA. Later, the code that launches the session's sandbox reads those pointers and stages the matching files. The field is needed for this because Anthropic does not mount files or GitHub repositories into self-hosted sandboxes.